**When an MCP App can only be opened by asking Claude**

Some users have to request an MCP App in a conversation because Claude can't offer it on their Artifacts page. This happens when the connector was installed from a Community listing, when the user lacks the unified Claude experience (chat and Cowork combined), or when the user's organization has no access to the feature. These are the limits on MCP App entry points. Only Verified directory connectors and custom connectors qualify, so developers should check organization, connector type and user experience before building a global entry point.